**Missing branches and expired GitHub connections in scheduled tasks**

A Claude Code cloud scheduled task, which is a research preview feature, can fail to start if a repository lacks the run's starting branch, if your GitHub access omits a repository, or if the GitHub connection has expired. Look on GitHub for the starting branch in each of the task's repositories, review which repositories your access covers, and reconnect an expired connection. These steps answer the **History** warning "The last run didn't start because its repository or branch wasn't available."